**Q: How should my collector confirm that incoming spans come from my Claude Platform on AWS account? My old habit is source-IP filtering.**

Drop that habit here and check a request header. On Claude Platform on AWS, the IP addresses that OpenTelemetry span deliveries come from can change, so an IP allowlist can start rejecting legitimate traffic.

A destination, the setting that tells the API your OTLP endpoint and how to authenticate with it, stores request headers for this purpose. Give it a credential, for example:

```http
authorization: Bearer YOUR_OBSERVABILITY_API_KEY
```

Then have your collector or proxy verify that value. If the header is wrong, the Console's **Delivery** column shows **Failing**, likely with an HTTP error of status 401 or 403.